**`turn.step` (Claude Code mods)**

`turn.step` fires when Claude Code is about to send one request to the model. A turn, meaning everything Claude does in answer to one prompt, fires it several times when it includes tool calls. A mod's hook on this event can read each request's token usage, send the request to a different model with `next({ ...e, model })`, or answer without calling the model. Subagents' requests trigger the hook as well and have `e.agentId` set, so test that field to handle only the main conversation.